Comparing job roles, tailoring a resume or cover letter, and getting ready for an interview are all parts of a job search. One Claude marketplace listing describes a plugin that lets users do these three things using their saved career profile and job details. That plugin is Parcel, made by Simon Ho.